**Cowork and Chat skipping `~/.claude/CLAUDE.md` in Claude Desktop**

Cowork and Chat leave `~/.claude/CLAUDE.md` and `~/.claude/rules` unloaded when the administrator's list of allowed folders contains the home folder or any folder higher up. Claude Desktop introduced this behavior in v18.19841.1 (2026-12-01). A separate symptom can appear on an SSH host, where a listed folder that is a symbolic link may stop working. The remedy there is to find the link's destination and put the project folders found there on the list. Both cases concern the `allowedWorkspaceFolders` key.